`POST /exports` (or the `export-design` MCP tool) is what the social-content-engine skill tells Claude to use once a Canva autofill job has succeeded. The skill, part of Anthropic's small-business plugin, has Claude export each design to a permanent PNG and look at it. Claude confirms that the image holds real assets and not Canva's default landscape, gray rectangles or lorem-ipsum text. A design is presented to the business owner only after this visual verification passes.